A reviewer assessing Claude Mythos 5 might bring two questions: how was the model evaluated for safety, and what was decided about deploying it? The same pair of questions can be asked of Claude Fable 5, which shares its specifications and pricing with Claude Mythos 5. Safety evaluations and deployment decisions are exactly the two subjects of one Anthropic document covering both models, the Claude Fable 5 and Claude Mythos 5 system card.